A systems architect is sketching an automated workflow and has to decide which boxes on the diagram call a language model and which run on older, simpler software. A teammate wants the model to do everything.

MVB Bank drew the line differently, as Anthropic's MVB Bank case study describes. In MVB's design, Claude handles only the steps that call for judgment, such as working out what a document means. Robotic process automation (RPA) and other established tools carry out the routine steps. AI is therefore used only where it is needed. The loan operations workflow shows the split: an automation built on Claude finds the needed information in a loan file, an RPA worker enters that data into the bank's system, and a person reviews the output. The architect can sort the boxes the same way, by asking which ones require judgment.